`strictPluginOnlyCustomization` is a Claude Code managed setting that blocks skills and agents stored in a home directory or in a repository's `.claude/` folder. It fills a gap, because the marketplace allowlist (`strictKnownMarketplaces`) and the sideload block (`disableSideloadFlags`) leave those locations uncovered.

```json
"strictPluginOnlyCustomization": ["skills", "agents"]
```

Several sources keep loading with the key set: bundled skills, built-in agents, and skills and agents from the managed policy directory or from plugins. Skills-directory plugins are the exception among plugins and do not load.